**Claude for small business: an overview of the Claude Academy collection**

Claude Academy groups its learning material into collections, and one of them, titled "Claude for small business", is aimed at owners and staff who want to get the most out of AI in their companies. The collection frames its purpose around work that small businesses already hand to AI every day, such as managing finances and developing marketing materials, in service of the goods and services their customers and communities rely on.

Three resources sit under the collection's "Start here" heading. They are "AI Fluency for small businesses", "How to install and use the Claude for Small Business plugin", and "Using Claude for your small business". The first is about skills and the other two are about a specific plugin.

"AI Fluency for small businesses" teaches owners and their employees practical ways of collaborating with AI. It does so through a model called the 4D Framework, named for its four parts, each beginning with the letter D:

1. Delegation
2. Description
3. Discernment
4. Diligence

The remaining two starting resources concern the Claude for Small Business plugin. One explains how to install that plugin and use it, and the other follows several of its workflows in practice. A reader who wants the conceptual grounding first can begin with the 4D Framework material, while a reader who wants to see the plugin working can open either plugin resource.